Three skippers at a sailing charter company each drafted the summary line for a folder of trip-briefing instructions. One left it blank, one wrote 1,400 characters about tides and provisioning, and one wrapped the text in `<summary>` tags.

None of the drafts is valid for a custom Agent Skill, the uploadable bundle of instructions and resources that Claude uses through the Messages API. The summary is the `description` field in the YAML frontmatter of `SKILL.md`. It must be non-empty, it can hold at most 1,024 characters, and it cannot contain XML tags. Each draft breaks one of those rules.

```yaml
---
name: charter-trip-briefing
description: Builds pre-departure briefings for charter guests, covering route, provisioning and boat rules.
---
```

The description is placed in the system prompt together with the Skill's name, so the long tide material belongs elsewhere in the bundle.